**How long should the "what we looked at" part of a Claude API latency report be? I've got about twenty notes and no feel for what to cut.**

Keep the handful of items that bear on the decision your reader has to make, and drop the rest. Two opposite mistakes are possible here. One is padding: listing options that don't matter. The other is hiding: saying nothing about options that were never tried. The same edit fixes both. Go through your twenty notes and keep the few that affect the choice. For each one you keep, state what happened when you tried it, or label it "untested" if you never ran it. A relevant option that you skipped stays in the report with that label.